A developer is building a travel-booking agent in Python with the Anthropic SDK tool runner, the helper that loops through tool calls for Claude. After dozens of flight searches the conversation gets long, and she has started writing code to stop the loop, summarize the history by hand and restart.

On-demand compaction, a Claude API beta in which Claude returns a summary block that replaces earlier messages, is built into the runner. She calls `compact_before_next_turn()` on the runner when she wants a summary. The runner lets the current turn and its tool calls finish, sends the compaction request, and swaps its history for the returned message. The method is `compactBeforeNextTurn()` in TypeScript, Java and PHP, `CompactBeforeNextTurn()` in C# and Go, and `compact_before_next_turn` in Ruby.

She must include the `compact-2026-09-04` beta herself when creating the runner, since the runner does not add it.